A failed `tool_result`, one with `"status": "failed"`, is how Anthropic's Python loop for async tools on the Claude Messages API reports three problems: a missing input, an unknown tool name and an exception from a tool. None of them ends the loop. Exiting at that point would lose Claude's response, which isn't stored yet, along with any late results (final results of slow calls) already collected. A block can't have both `status` and `is_error`.

```python
{"type": "tool_result", "tool_use_id": tool_use_id, "content": "Missing input: package", "status": "failed"}
{"type": "tool_result", "tool_use_id": tool_use_id, "content": f"Unknown tool: {name}", "status": "failed"}
```